Tomás runs video infrastructure for a fitness studio's live classes, and he needs his Linux bot to know when it should quit once a class ends. The Zoom plugin's Linux Video SDK example, "Session Join Pattern" in `anthropics/knowledge-work-plugins`, keeps that state inside `BotDelegate`, the class that receives Zoom Video SDK callbacks. A private `std::atomic<bool> running_` records whether the bot should keep going:

```cpp
public:
    BotDelegate() : running_(true) {}
    
    bool isRunning() const { return running_; }
    void stop() { running_ = false; }

private:
    std::atomic<bool> running_;
```

The constructor sets the flag to true. Because the member is private, other code reads it through `isRunning()` and clears it through `stop()`, which sets it to false. The example's `onSessionLeave()` callback also sets `running_ = false`, so Tomás can check `isRunning()` to learn that the bot has left the session.